**Q: Leadfeeder in Claude: I sign in with my own Leadfeeder account, right?**

Yes. To use the Leadfeeder connector for Claude, you sign in with your own Leadfeeder account. Leadfeeder is the service that shows which companies visit your website and how well they fit your ideal customer, and the connector lets you work with it through plain-language requests to Claude. Its listing in the Claude marketplace pairs the sign-in with a statement about control: "You sign in with your own Leadfeeder account and stay in control of what the assistant can do." The assistant in that sentence is Claude, working through the connector's tools.